While reconciling old usage logs, an operations analyst finds model IDs that do not show up when she asks the Claude API for its models. She suspects typos in the logs, but the default filter may explain it. Without a filter, the beta List Models endpoint (`GET /v1/models`) returns only `active` and `deprecated` models. Models in the `retired` stage appear only when that stage is asked for by name.

The `lifecycle[]` query parameter picks the stages. It takes up to 3 values out of `active`, `deprecated` and `retired`, and a model is included when it is in any of the given stages. To see all three:

```bash
curl -G https://api.anthropic.com/v1/models \
    --data-urlencode 'lifecycle[]=active' \
    --data-urlencode 'lifecycle[]=deprecated' \
    --data-urlencode 'lifecycle[]=retired' \
    -H 'anthropic-version: 2026-10-21' \
    -H "Authorization: Bearer $ANTHROPIC_API_KEY"
```